`workspace_id` is an optional string body parameter of the Claude API's beta Update Federation Rule endpoint. It replaces the federation rule's existing single workspace enablement, and the previous workspace is removed. If the rule is enabled for more than one workspace, the request is rejected with 400; use the `/federation_rules/{federation_rule_id}/workspaces` sub-resource in that case.

```json
{"workspace_id": "workspace_id"}
```